"Staggering" is the word customers used for the efficiency of one legal and tax AI tool, as quoted in Anthropic's guide "Building effective AI agents." Their time estimate was their own expectation: they "can easily see it cutting the time in half, maybe even more." The benefit they named was that professionals can "focus on higher-level, more strategic work." They were describing CoCounsel, which Thomson Reuters powers with Claude.